# Code Review: Windows Setup Notes for Claude Code

A teammate proposed these onboarding notes for installing Claude Code on Windows:

```text
1. In Windows PowerShell, run: curl -fsSL https://claude.ai/install.sh | bash
2. If that fails, open CMD and run: irm https://claude.ai/install.ps1 | iex
3. npm users who see "running scripts is disabled on this system": reboot.
```

**Comment on line 1.** This is the macOS/Linux installer. Windows PowerShell treats `curl` as an alias for `Invoke-WebRequest`, which rejects `-fsSL`, so readers will get `A parameter cannot be found that matches parameter name 'fsSL'`. Replace it with:

```powershell
irm https://claude.ai/install.ps1 | iex
```

**Comment on line 2.** The command is valid but paired with the wrong shell. CMD answers `'irm' is not recognized`, since that line is written for PowerShell. Either send readers to PowerShell, which they can find by searching "PowerShell" in the Start menu, or give them the command made for CMD:

```batch
curl -fsSL https://claude.ai/install.cmd -o install.cmd && install.cmd && del install.cmd
```

**Comment on line 3.** The message comes from PowerShell's execution policy blocking npm's `.ps1` launcher scripts, so the note should address that policy. One fix allows locally created scripts for the current user, after which the failed command should be retried:

```powershell
Set-ExecutionPolicy -ExecutionPolicy RemoteSigned -Scope CurrentUser
```

**Verdict:** changes requested on all three lines.